`/sourcegraph:sg-file` is the file command of the Sourcegraph plugin for Claude Code, a plugin that connects to the user's Sourcegraph instance via MCP.

```
/sourcegraph:sg-file
```

According to the plugin's marketplace listing, the command retrieves a file from any repository and summarizes it. In doing so it highlights the file's key symbols and suggests related files that the user could explore next.